A developer whose manual attempt to attach a Claude Tag Bundle to a group direct message was refused won't find a workaround in the Claude Tag API (beta, Claude Enterprise organizations only). That attachment isn't available through the API in either state of the mode. The same is true of disconnecting a workspace or Enterprise Grid and of refused setting changes on the Slack defaults, meaning Claude Tag's **Slack** page in claude.ai. The way forward is for an organization owner to first turn off Claude Tag read-only mode.